**After upgrading to a Claude 4.6 model, requests that end on an assistant turn get a 400. Did I break the JSON?**

The likely cause is prefill, which means placing a prefilled assistant message last in the conversation. Claude 4.6 and later models, along with Claude Mythos Preview, do not support it. They respond with a 400 like this:

```json
{
  "type": "error",
  "error": {
    "type": "invalid_request_error",
    "message": "This model does not support assistant message prefill. The conversation must end with a user message."
  }
}
```

Remove the trailing assistant message so that a user message comes last. To shape the response without prefill, the Claude API gives you three options: structured outputs on models that support it, instructions in the system prompt, or `output_config.format`.